**Q: Is the "Putting It All Together" video in AI Fluency for Creative Work just theory, or is there a worked example?**

There is a worked example. The 12-minute video in that Claude Academy lesson uses one illustrator's work and workflows to demonstrate the course's full analytical flow. It shows how to move from articulating a practice, to analyzing the work with the course's lenses, to applying Delegation and Diligence. The illustrator's case demonstrates how that one process arrives at different outcomes for different pieces of work.